An invitation to a Claude organization can be rejected or deleted, and the Compliance API activity feed logs each outcome under its own type. Either record identifies the invite by tagged ID in `invite_id`, though that field is optional and can be missing or null. A rejection shows up as `org_user_invite_rejected` and a deletion as `org_user_invite_deleted`. This request filters the feed to both:

```
GET /v1/compliance/activities?activity_types[]=org_user_invite_rejected&activity_types[]=org_user_invite_deleted
```